**Annotated listing: one Admin API call that starts span export (Python SDK, Claude API)**

This program adds a telemetry destination, the endpoint where the Claude API delivers OpenTelemetry spans.

```python
import anthropic

client = anthropic.Anthropic()

destination = client.organization.telemetry_destinations.create(
    endpoint_url="https://gateway.example.com/otlp",
    headers={"authorization": "Bearer YOUR_OBSERVABILITY_API_KEY"},
    traces={"content_mode": "metadata_only"},
    workspaces={"type": "all"},
)

print(destination.id)
```

**`anthropic.Anthropic()`** names no profile, yet the call needs admin credentials. If you signed in to the `ant` CLI as an admin with `--profile`, that profile is active and this client picks it up, unless `ANTHROPIC_API_KEY` is set. When you finish, `ant profile activate` with the earlier profile switches back; the sign-in prints that name.

**`endpoint_url` and `headers`** belong to your observability platform. The bearer value authenticates the API to that platform.

**`traces`** requests metadata only. The same object holds `traces.max_content_bytes`, which you set to a size in bytes that your platform accepts. C# and Go spell it `Traces.MaxContentBytes`, and Java and PHP spell it `traces.maxContentBytes`.

**`workspaces`** covers the whole organization. Once delivered, the data is held outside Anthropic by the service that you chose, under its retention and access controls.

Other methods of the telemetry destinations API list, test, change or delete destinations, and add or remove a single workspace.

A job that later replaces the credential in `headers` should send an `org:admin` token for a service account with the admin role. Console Admin API keys are always refused for destination changes, and other API keys are refused by default. After a refusal the old credentials remain, and deliveries fail when your platform revokes them.